Prospective students at a coding bootcamp meet the brand several times before enrolling, and the admissions marketer wants every contact to receive some credit. She is unsure whether to share it evenly or favor the most recent contacts.

The performance-report skill in Anthropic's marketing plugin describes an attribution model, a rule for crediting touchpoints with a conversion, for each choice. Linear attribution gives equal credit to all touchpoints. It is best for a fair representation of all channels, and its limitation is that it does not reflect relative impact. Time-decay attribution gives more credit to touchpoints closer to conversion. It is best for a balanced view favoring recent interactions, though it may undervalue awareness.

Under linear, an early podcast ad counts as much as the final email. Under time decay, the email counts for more and the podcast's role may be understated.